**Next steps for EFS and Enterprise Data Controls after access**

Enterprise Frontier Safeguards (EFS, beta) and Enterprise Data Controls share one set of terms on Claude Platform, but their paths split once access is granted. A company that uses EFS continues by adding cloud resources. A company that uses only Enterprise Data Controls doesn't need a storage bucket of its own. Access is granted when the Claude Console's Programs page shows **Configure**.